In Anthropic's minimal Java example for Claude Managed Agents (beta), `.asyncTools(BetaManagedAgentsSessionAsyncToolsEnabledParams.builder().build())` is the line that turns on async tools. It sits on the `SessionCreateParams` builder, so the setting is made when the session is created. The agent creation call in that example contains nothing about async tools.

```java
var session = client.beta().sessions().create(SessionCreateParams.builder()
    .agent(agent.id())
    .environmentId(environment.id())
    .asyncTools(BetaManagedAgentsSessionAsyncToolsEnabledParams.builder().build())
    .build());
```